An importer of kitchen equipment is building an agent on Claude Platform that writes supplier-country briefings in both English and Chinese. The developer wants published numbers that cover both languages before testing models herself.

Anthropic's guidance on cost and intelligence includes such a measurement, made on DeepResearch Bench II (Li et al., arXiv:2601.08536, 2026). The full benchmark has 132 research tasks across 22 domains, each graded against binary rubrics, meaning pass-or-fail criteria derived from experts. Anthropic did not run all 132. On November 3, 2026, it measured a 50-task subset drawn from every theme, split evenly between English and Chinese, with one attempt per task and 3 runs per setting.

The even split puts both of her languages in the sample. She can use the results to shortlist models, then compare them on cost per completed task using her own briefings.